Priya runs deployment automation for a logistics company. One morning, a non-human account that her build pipeline relies on no longer belongs to the staging workspace, and nobody remembers touching it. She has been scrolling through old chat threads to piece together what happened.

The Claude Compliance API activity feed, `GET /v1/compliance/activities`, tracks a service account's workspace membership with three activity types: one for being added, one for being removed and one for a role update. Priya can request all three with the `activity_types[]` filter:

```
GET /v1/compliance/activities?activity_types[]=platform_service_account_workspace_member_added&activity_types[]=platform_service_account_workspace_member_removed&activity_types[]=platform_service_account_workspace_member_updated
```

Each record carries `service_account_id` and `workspace_id`, so she can match the pipeline's account to the staging workspace, and each has an `actor`. A page can hold fewer than `limit` activities while `has_more` is `true`, so she keeps paging until `has_more` is `false`.